`fingerprint` is a string field of the `BetaOrganizationTunnelCertificate` object in the Claude Admin API. It holds the SHA-256 fingerprint of the certificate, written as a lowercase hex string. The object comes back from Create Tunnel Certificate, the deprecated beta endpoint that registers a public CA certificate for an MCP tunnel. An example value appears below.

```json
"fingerprint": "9f86d081884c7d659a2feaa0c55ad015a3bf4f1b2b0b822cd15d6c15b0f00a08"
```